# Counting enabled members before deferring the browser toolset

Deferral for tool search in Claude's browser use tool is governed by one rule: `defer_loading` has to resolve to an identical value on all enabled members of `browser_toolset_20260801`. The default is `false`, meaning the definition is not deferred, and a half-deferred toolset isn't possible. Knowing which members are enabled therefore tells you where the field must be set.

**Starting point.** With no `configs`, 27 members are enabled and four optional ones are not. Deferring this toolset means setting `defer_loading` on those 27.

**Changing the set.** `configs` maps a member name to an object with `enabled` and `defer_loading`. List only what you change, since anything left out retains its default.

```json
{
  "type": "browser_toolset_20260801",
  "configs": {
    "read_console": { "enabled": true },
    "left_mouse_down": { "enabled": false },
    "left_mouse_up": { "enabled": false },
    "hold_key": { "enabled": false }
  }
}
```

This entry suits an executor (the application code that performs the calls) with console reads but without low-level pointer or key-hold control. The count is 27 + 1 − 3 = 25 enabled members. None sets `defer_loading`, so all 25 agree on `false`. Deferring would require all 25 to resolve to `true`.

**What justifies each change.**

- An addition such as `read_console` needs two things to be true: your executor implements the member, and the task calls for it.
- A removal takes the member out of the definition Claude is given. Keep an error result ready for it regardless, because a call naming a disabled member remains possible.

The entry's other fields, `cache_control` and `allowed_callers`, sit beside `configs` and follow the client toolset rules that the computer use toolset shares.